Reading through a report on her studio's Claude organization, operations manager Hana notices that some security checks show a value such as "On" and others show nothing at all. She asks whether the blank ones are broken.

The report comes from the Compliance API endpoint `GET /v1/compliance/organizations/{organization_id}/security_posture`, which returns two kinds of control. A manual control is one that only a person can check, and its `current_value` is null. An automatic control reads a value from the organization, usually one of its settings. Some automatic controls are then checked against a recommended value, but not all of them are.

Many of Hana's blanks may therefore be manual controls. A null `current_value` doesn't prove this, though. It is also null while `status` is `not_evaluated`, and while it is `not_applicable` because the control depends on another setting's value. She should read each control's `status` for the reason.